A Word document intended for screen reading can pair Georgia headers with a Verdana body. Where broad support matters most, Arial serves for headers and body alike, a choice called clean and professional. For classic serif headers above modern sans-serif text, Times New Roman goes with an Arial body. These three recommendations appear under "Professional Font Combinations" in docx-js.md, the `docx` library tutorial in the Resume Generator demo's docx skill in Anthropic's claude-agent-sdk-demos repository.